# Run review: the browser reached a site our URL policy would have refused

**Setup.** Our agent used the beta browser and computer toolsets in the Anthropic Python SDK with Claude Opus 5.6. `MyBrowser` and `MyDesktop` are our drivers, `url_policy` is our allowlist check, and `confirm` is our desktop approval callable.

```python
with (
    MyBrowser(backend, url_policy=url_policy) as browser,
    MyDesktop(display, confirm=confirm) as desktop,
):
    runner = client.beta.messages.tool_runner(
        model="claude-opus-5-6",
        max_tokens=1024,
        tools=[browser, desktop],
        messages=[{"role": "user", "content": "Copy the pricing table into the spreadsheet."}],
        stream=True,
        run_tools_eagerly=True,
    )
    for stream in runner:
        print(stream.get_final_message())
```

**What happened.** A clicked link on an allowed page opened a domain outside the allowlist, and `url_policy` was never called for it.

**Cause.** The code was correct and our assumption was wrong. The SDK consults the URL policy before each `navigate` to a URL and at no other time. Link clicks, redirects and the requests a page issues on its own all bypass it.

**Fix.** We now intercept requests inside the browser driver.

**Follow-up review.** We checked the other two options that only the browser class offers. `file_policy` governs upload roots and download path exposure, and the `_browser_state` method supplies the state report. TypeScript names the three `urlPolicy`, `filePolicy` and `browserState`.

Someone proposed adding `confirm` to the browser as well. It helps, with one limit: an approval rests on the most recent state report. The page may have changed since then, and the SDK takes no second look before running the approved call.